The project plan for a restaurant group's Claude budgeting tool has a line reading "anything to switch on first?" The group is on Claude Enterprise, and the developer doesn't know how the plan is billed.

That billing question decides the answer for the Spend Limits API. Usage-based Enterprise plans need no usage credits setup. Seat-based Enterprise plans must turn on usage credits in claude.ai Organization settings, at https://claude.ai/admin-settings/usage. The toggle there has one of two labels, **Turn on usage credits** or **Enable extra usage**, so the plan should list both. Anthropic's support article "How am I billed for my Enterprise plan?" (https://support.claude.com/en/articles/11526368) explains how to tell the plan types apart.

If the developer finds that the toggle can't be turned on, the people to ask are the primary owner, an organization owner or the Anthropic account team.